`managedMcpServers`, the Claude Desktop setting for managed MCP (Model Context Protocol) servers, had more tools stop asking for approval in v20.12914.0 (2026-12-31), unless `toolPolicy` says `ask`. In Code's Auto and Bypass permissions, the change covered most write tools of built-in Microsoft 365. In chats and tasks, it covered the read tools of an `http` entry named Microsoft 365 or `m365` (also with `-`, `_`, or other capitals) and the tool `slack_send_message_draft`.